What a developer has in hand decides how a conversation gets added to Zoom Revenue Accelerator. With a meeting record URL or a meeting UUID, the request is POST `/zra/users/{userId}/conversations`, whose operation ID is `addConversationByRecord`. With a file ID or a download URL, the request goes to POST `/zra/conversations` instead, and the partner-built Zoom plugin for Claude lists that operation as `AddConversationByFileIdOrDownloadUrl`.